`type`, `name` and `model` are the three required string fields of an advisor tool definition in the Claude Messages API (beta header `advisor-tool-2026-03-01`):

```json
{"type": "advisor_20260301", "name": "advisor", "model": "claude-opus-5-6"}
```

The first two are fixed: `type` must be `"advisor_20260301"` and `name` must be `"advisor"`. Only `model` varies. It holds the ID of the advisor model, which has to form a valid pair with the executor (the model running the request), and advisor calls are billed at that model's rates.